**`display`, `max_tokens` and task budgets with Claude thinking**

Three Claude API settings serve three different goals when Claude thinks. `display`, a field inside `thinking`, set to `"omitted"` removes thinking text from responses; it leaves unchanged what Claude generates and what is billed. `max_tokens` places a hard limit on output, counting thinking and text together. A task budget gives a target for a whole agent loop rather than for one request. The first two look like this on Claude Sonnet 5.5:

```json
{
  "model": "claude-sonnet-5-5",
  "max_tokens": 16000,
  "thinking": {"type": "adaptive", "display": "omitted"}
}
```